**Troubleshooting: a new Managed Agents session fails and its vault is missing from the list**

*Applies to vaults in Claude Managed Agents (beta), Python SDK. A vault holds one end user's third-party credentials and is attached to a session by ID.*

**Symptom.** This call used to work and now fails, while an earlier session for the same user keeps running:

```python
session = client.beta.sessions.create(
    agent=agent.id,
    environment_id=environment.id,
    vault_ids=[vault.id],
    title="Alice's Slack digest",
)
```

The vault also no longer shows up when you list vaults.

**Likely cause.** The vault was archived. Archival treats sessions differently depending on timing: new ones that name the vault fail, and ones already in progress carry on.

**How to confirm.** Repeat the list request with `include_archived=true`. A default listing skips archived records, so absence from it proves nothing. Results come in pages with the most recent records at the front, so an older vault may be several pages in.

- If the vault appears, it was archived, which is done with `POST /v1/vaults/{id}/archive`. That operation reaches every credential in the vault. Their records are kept for auditing, but their secrets have been purged.
- If it appears on no page, and the ID and workspace are right, it may have been deleted. Deletion of a vault or credential is permanent and keeps no record.

**Fix.** Create a new vault, register the user's credentials in it, and pass the new ID in `vault_ids`. Where you want to be able to trace such events later, have cleanup code archive vaults instead of deleting them.